**Q: Can I approve a member's increase request with an amount like "750.50", or with a period that isn't monthly?**

Neither works. The approve endpoint for spend limit increase requests in the Claude Enterprise Admin API (public beta, for Enterprise organizations with usage credits enabled) expects `amount` as a non-negative integer decimal string in minor units. It returns 400 when `amount` is negative, fractional, or not a valid decimal string. For $750.50 in USD, send `"75050"`.

The optional `period` field defaults to `"monthly"`, and any other value returns 400 with the message "period: not yet supported". A valid body for `POST /v1/organizations/spend_limit_increase_requests/{spend_limit_increase_request_id}/approve` can leave the field out:

```json
{"amount": "75000"}
```